# How to run a TypeScript agent that follows your project's CLAUDE.md

A CLAUDE.md file holds persistent project context and instructions for Claude. In the Claude Agent SDK for TypeScript (`@anthropic-ai/claude-agent-sdk`), two separate options give an agent both Claude Code's coding-agent prompt and those project conventions.

**Step 1: choose the prompt.** Set `systemPrompt` to the `claude_code` preset, which is the system prompt the Claude Code CLI uses.

**Step 2: enable the level where CLAUDE.md lives.** The `settingSources` option must include that level. For a project-level file, the value is `"project"`. Passing an empty array means CLAUDE.md is not loaded.

**Step 3: iterate over the stream.**

```typescript
import { query } from "@anthropic-ai/claude-agent-sdk";

const messages = [];

for await (const message of query({
  prompt: "Add a new React component for user profiles",
  options: {
    systemPrompt: {
      type: "preset",
      preset: "claude_code"
    },
    settingSources: ["project"]
  }
})) {
  messages.push(message);
  if (message.type === "assistant") {
    console.log(message.message.content);
  }
}
```

**Step 4: know what arrives.** `query()` yields messages while Claude works. The stream contains a system init message, assistant messages, user messages that carry tool results, and one final result message reporting the session outcome. The loop above stores all of them but prints only Claude's replies: it tests `message.type === "assistant"` and reads the nested `message.message.content`.

Python programs make the same check differently. They import `AssistantMessage` from `claude_agent_sdk`, test `isinstance(message, AssistantMessage)`, and read `message.content`, with no extra nesting. The Python option name also changes, from `settingSources` to `setting_sources`.